**Reading an encoded document and its MIME type**

A MIME type such as "application/pdf" and the Base64-encoded document data are the two values reported for an encoded document in a deployment's initial user message. The type is in `media_type` and the encoded content is in `data`, both read-only strings. With the Anthropic Terraform provider, the `anthropic_beta_deployments` data source places them in the `base64` variant of `items.initial_events.user_message.content.document.source`.

```text
source
  base64
    data         # Base64-encoded document data
    media_type   # e.g., "application/pdf"
```